# How to get a side-by-side vendor comparison from Claude

This procedure turns a stack of competing vendor proposals into one comparison spreadsheet, using a chat conversation with Claude.

**1. Gather the proposals as they are.** Claude works with a variety of file formats and types of data. You do not need to organize the documents or clean them up first.

**2. Add the files to the conversation.** There are two ways. Click the (+) button in the chat and upload the files, or drag them directly into the conversation.

**3. Say what matters for your decision.** The proposals hold the raw terms, and your message supplies the priorities. For example: "I've uploaded proposals from three payroll providers. Compare their costs, contract terms and support options in a spreadsheet that shows everything side by side."

**4. Let Claude do the reading.** Claude reads each proposal completely and extracts the pricing and terms. It then identifies the differences that bear on your decision and creates the comparison spreadsheet.

**5. Download the Excel file and open it.** The preview in the chat displays only the basic structure of the spreadsheet. The proper formatting, the color-coding that makes the comparison easy to scan, and the notes in cells that highlight concerns are in the Excel file, so review the comparison there to see all of it.